**Keeping a rotating search key out of the configuration**

Jonas administers Macs at an architecture practice. The firm's Brave search key changes from time to time, and he does not want to push a new profile for Claude Desktop on 3P (third-party) on each change.

A `websearch` entry in `managedMcpServers`, which turns on the bundled web search connector, has a `headersHelper` field for this. It names a script that prints the auth header as a JSON object to stdout. Jonas writes one that reads the current key:

```sh
#!/bin/sh
printf '{"X-Subscription-Token":"%s"}' "$(cat /opt/studio/keys/brave)"
```

He sets `"headersHelper": "/opt/studio/brave-auth.sh"` in the entry. The script runs before each request, but its output is cached for the time set in `headersHelperTtlSec`, 300 seconds by default. Jonas sets the value in an MDM profile, so it needs no user approval, whereas a value delivered by a bootstrap server can require one.